**Picking a map key in a Rust service**

A trading-card marketplace has a Rust service that groups incoming messages by background job while an agent prices collections. The developer needs one reliable key and wants to know when it can be missing.

Claude Managed Agents (beta) provides `workflow_run_id`, a `wrun_…` value that identifies a workflow run, the execution of a program the agent wrote to run many agents. Every `workflow_run.*` event includes it. A thread belongs to the run if its `session.thread_created` event had that ID.

The value is absent in exactly one case: a `workflow_run.error` when no run was created. JSON shows `null`, Rust and Python give `None`, Ruby `nil`, Java `Optional.empty()`, and Go `""`. The service should handle that case separately and key everything else by the ID.

In other SDKs the field is `workflowRunId` (Java), `workflowRunID` (PHP), or `WorkflowRunID` (C# and Go).